The certificate option of a Claude Enterprise MCP tunnel is one of three choices, and it determines how you track the server certificate and the certificate authority (CA):

- **Setup token:** the server certificate's date is in your install, and the CA's date is on the tunnel's page.
- **Your own CA:** the same two locations apply, and you replace the CA more than 90 days early.
- **Your own server certificate:** you set both dates yourself.

The connect token doesn't vary by option. Its date is on the tunnel's page, and you replace it before then.